`thinking: ['type' => 'disabled']` turns off thinking on Claude Opus 5, a model that otherwise thinks by default, but the Claude API accepts it only at effort `high` or lower. Effort is the setting passed through `outputConfig:` in the Anthropic PHP SDK. A Claude Opus 5 request that pairs disabled thinking with effort `xhigh` or `max` returns a 400.